**By when must end-customer ZDR setup be finished?**

Before you offer it. The setup for giving your customers ("end customers") zero data retention (ZDR) on the covered Claude models has to be complete before an end customer is offered ZDR on those models.

One exception exists. If Anthropic gave your company a later date for a specific model, complete the steps for that model by that date instead. The extension belongs to that model only, and other covered models keep the default deadline.

A later date also doesn't necessarily postpone everything for that model. You might need to accept the terms ahead of it, so keep acceptance on its own line in your schedule.